`call_claude_with_template(prompt_template, variables)` is the Claude Cookbook helper that samples Claude's response to a test case, using the Anthropic Python SDK. `variables` is a dictionary from variable names to values. Each `{{var}}` placeholder is replaced with its value, and the filled template is sent as a user message. `CLIENT` is `anthropic.Anthropic()` and `MODEL_NAME` is `"claude-sonnet-5-5"` in the synthetic test data notebook.

```python
filled_template = prompt_template
for var, value in variables.items():
    filled_template = filled_template.replace(f"{{{{{var}}}}}", value)
response = CLIENT.messages.create(
    max_tokens=8000,
    messages=[{"role": "user", "content": filled_template}],
    model=MODEL_NAME,
)
```